**Docs feature of the Expo connector**

The Expo connector, listed on the Claude marketplace, has a Docs feature among its key features. It lets the agent search the latest Expo documentation and read it. Docs sits alongside the connector's other features, which cover devices, builds and submissions, CI/CD workflows, observability and store feedback.